A farming cooperative summarizes thousands of field reports in bulk. The Python script that prints its bulk-processing limits crashes when it joins model names into a string, because the value it receives is `None`.

In Claude Platform's Rate Limits API, an entry's `models` field can be null, so it needs a check before joining. This version lists the organization's batch rate limits:

```python
client = anthropic.Anthropic()

for entry in client.organization.rate_limits.list(group_type="batch"):
    models = f" ({', '.join(entry.models)})" if entry.models else ""
    print(f"{entry.group.type}{models}")
    for limit in entry.limits:
        print(f"  {limit.type}: {limit.value}")
```

`entry.group.type` names the category of the rate limit group, and each item in `entry.limits` has a `type` and a `value`. The loop fetches more pages automatically, so no cursor handling is needed. The default client reads the Admin API key from `ANTHROPIC_API_KEY`, and a key scoped to a single workspace doesn't work.